Each week a bike shop owner adds new repair jobs to a tracker, looks up old ones, and occasionally needs a new field or wants to drop one. She asks whether Claude has tools for both the fields and the entries.

The Zoom Canvas listing on the Claude marketplace says Claude can manage data tables, and it names four tools for columns and four for rows.

The column tools are:

- `canvas_data_table_create_column`
- `canvas_data_table_list_columns`
- `canvas_data_table_update_column`
- `canvas_data_table_delete_column`

The row tools are:

- `canvas_data_table_create_rows`
- `canvas_data_table_query_rows`
- `canvas_data_table_update_rows`
- `canvas_data_table_delete_rows`

Both sets have create, update and delete tools. They differ in the fourth: columns have a list tool, while rows have a query tool. Her fields would be columns, and her repair jobs would be rows.